**Reading chat, local, and cloud session records**

An Enterprise organization on the unified HIPAA configuration that needs to monitor chat activity, local sessions in Claude Code and Cowork, and cloud sessions can do so with the Compliance API, provided it is turned on for the organization. Local sessions are readable for a maximum of 30 days, and a shorter retention period reduces that window. If Claude Code sessions are missing, one cause is zero data retention (ZDR) for Claude Code, which prevents their capture while it is in place.